Home brewers use a small fermentation-help app to ask Claude about their batches of cider and mead. Occasionally a request is refused, and the solo developer's workaround is a message telling the user to "try rephrasing." He would rather the app try a different model by itself, using logic he writes and controls.

That is the pattern Claude Platform calls retrying a refused request on another model. It runs in the developer's own code and has two core steps. First, the code detects the refusal, that is, it recognizes that the Claude API response declined the request. Second, it sends the request to a second model. After that, the conversation is kept on the second model. A sample and its result appear in Anthropic's example "Retrying a refused request on another model".